A DevOps engineer wants something to run whenever a Claude Code session begins. He configures a prompt-type hook for the `SessionStart` event, and Claude Code answers with an error telling him to "use a command-type hook instead".

That message came with Claude Code 2.1.142, released May 14, 2026, which improved the hook configuration error. Configuring a prompt-type or agent-type hook for `SessionStart`, `Setup`, or `SubagentStart` began showing this clear error. Switching his hook from prompt-type to agent-type would trigger the same message, and so would moving it to `Setup` or `SubagentStart`. The fix is the one the error names: he rewrites the hook as a command-type hook and keeps it on `SessionStart`.